**What Claude Cowork is and where it runs**

Claude Cowork is the part of Claude to which a person hands real work. The division of labor is simple: the person sets the goal, and Claude works out the route to it. Operating in the files and tools that the person selects, Claude carries multi-step tasks from beginning to end.

Anthropic is merging Cowork into a unified Claude experience. In that experience each conversation begins as a chat. When a task calls for it, Claude draws on Cowork's capabilities, with permission to read, edit and create the files the person chooses, so that the task is completed rather than merely explained. The rollout across plans is still in progress. An account or organization that has not yet received it finds Cowork next to Chat.

Cowork is available on desktop, web and mobile, so the desktop app is not a requirement. What the desktop app contributes is reach that web and mobile lack, namely the folders and applications on the person's own computer. Anthropic advises starting there if that is where the work lives.

The range of readable files is broad. Cowork understands Word documents, PDFs, plain text, Markdown, HTML, JSON, CSV and TSV, along with Excel spreadsheets, PowerPoint presentations and Jupyter notebooks. Common image formats such as .png, .jpg, .jpeg, .gif, .svg and .webp are covered, as are YAML, XML and TOML data and config files. Plugins, which bundle tools, knowledge and workflows into a single install, allow additional files to be viewed.